A customer-support lead gets a complaint from a shopper whose very long chat with the store's assistant ended with a message asking them to begin a new conversation. She asks whether something broke.

Nothing did. On the Claude 5.5 models, the Messages API runtimes of the anthropics/commerce-agents repository keep the stored conversation append-only: messages are added and the history is never trimmed. A session therefore runs on the model's context window, the amount of conversation the model can take in. A turn that reaches that window ends with a notice to start a new conversation, and the API refuses a longer one.

For sessions that regularly run long, the repository's deployment guide offers `clear_tool_results_above_tokens`, which has the server clear the oldest tool results from its own copy of the conversation. That field is off by default.